Effort, the Claude Platform parameter that trades Claude's intelligence against token spend, speed, and cost, is worth experimenting with in computer use workloads on Claude Opus 4.8. Its levels are `low`, `medium`, `high`, `xhigh`, and `max`. Trying different levels can help tune how the model behaves while it operates a computer, which makes effort a second setting to test alongside the resolution of the images you send.